In Anthropic's Claude for Financial Advisors plugin, the `/pre-meeting` skill treats "no plan on file" as a normal, informative answer from a working planning connector such as MoneyGuide, not as a degraded read. Net worth still comes back and still goes in the prep document. Probability of success and goals are marked not applicable for that household rather than left blank. An absent probability of success is never shown as zero, never dropped silently and never marked pending.